To put a configured agent to work in Claude Managed Agents, a developer combines a pre-created agent's ID, an environment that describes container provisioning, and some initial instructions. The result is an interaction that keeps state and emits a stream of events as the agent works. This resource is the Session, and its endpoint is `/v1/sessions`.